Ingrid builds a Python tool that has Claude review an entire legacy codebase. She splits the repository into chunks because it is so large, and she wants tool calls to stream in finer pieces while they are produced. Her environment still carries version 0.53.0 of the Anthropic Python SDK.

Two later releases of the Anthropic Python SDK are relevant. Version 0.54.0, released on 2025-06-10, added client support for `fine-grained-tool-streaming-2025-05-14`, which concerns the streaming of tool calls. Version 0.63.0, released on 2025-08-12, added `context-1m-2025-08-07`, a beta that concerns context size. The dates inside the identifiers differ from the SDK release dates, so Ingrid should copy them exactly. Installing at least 0.63.0 puts her past both additions.